Porting a library cataloguing tool from shell scripts to the Anthropic SDK, a developer finds the same opt-in header line repeated in every script, from defining the agent to starting each run. He wonders which of the ported calls still need it spelled out.

The tool uses Claude Managed Agents, a beta feature enabled by the header `managed-agents-2026-04-01`. The SDK sets that header automatically on six namespaces:

- `client.beta.agents.*`
- `client.beta.environments.*`
- `client.beta.sessions.*`
- `client.beta.vaults.*`
- `client.beta.deployments.*`
- `client.beta.deployment_runs.*`

He can drop the header line from calls in any of them. Two neighbouring namespaces behave differently. `client.beta.memory_stores.*` gets `agent-memory-2026-07-22` instead, and adding `managed-agents-2026-04-01` there returns a 400. `client.beta.files` does not add the Managed Agents header, so listing a session's files by `scope_id` needs `betas: ["managed-agents-2026-04-01"]` passed explicitly.